**Why the licensing memos got pricier**

At a music-licensing startup, the finance lead notices that rights memos written by Claude Opus 5.6 cost more than last month. The developer traces the change to a paragraph added to the Claude API system prompt after lawyers found memos incomplete:

```text
Do not set yourself a word, page or item target. Keep each point tight, but never shorten the work by leaving points out: the reader uses it as the full record and will not re-read the sources, so anything omitted is lost to them. Keep any summary short and let the body run as long as the material needs.
```

The increase is the expected price of that text. When Anthropic tested it on Claude Opus 5.6, responses to legal and research tasks ran 25–35 percent longer and were 15–25 percent more expensive, and the legal work came out more complete. The team keeps it for the memos, where missing points were the complaint, and removes it from features that never lacked detail, because it is not recommended as a default.